# Questions and answers: what Claude Code allowed, asked about and did in the background (July 8–9, 2026)

**My push remote is not `origin`. Did `/commit-push-pr` handle that?**
Claude Code 2.1.206 (July 9, 2026) made the command auto-allow `git push` to the repository's configured push remote as well as to `origin`. The configured remote meant `remote.pushDefault`, or the only remote if just one existed.

**When did auto mode stop to ask about `rm -rf`?**
Auto mode is a Claude Code permission mode. Version 2.1.205 (July 8, 2026) improved it to ask first when the target of `rm -rf` was a variable it could not resolve from context.

**Were session transcript files protected?**
In auto mode, yes. A rule added in 2.1.205 blocked tampering with them.

**Could a background task notification pass for my approval?**
Version 2.1.205 targeted that risk. The notifications were changed to say explicitly that no human input had occurred, which prevented fabricated in-transcript approvals from being acted on.

**Why did attaching to a background agent after an update used to be slow?**
The stale session was upgraded at attach time. Version 2.1.206 moved that step earlier, so background agents upgraded to the new version in the background right after a Claude Code update.

**What did Ctrl+X do in the agents view?**
In 2.1.206 it was changed to remove a completed session permanently from the view that `claude agents` opens. The same release note said that deleted background jobs stayed deleted.